**How to collect an outcome's result without holding a stream open (Python)**

Suppose a script starts a long job in Claude Managed Agents (beta) and comes back to it later. The job is an *outcome*: a task with a rubric that a separate grader scores after each iteration of the agent's work. These steps find the verdict and then the files.

**1. Choose how to learn the verdict.** There are two routes. A client that stays connected to the session's event stream watches for `span.outcome_evaluation_end`. A client that checks in now and then polls the session and reads its `outcome_evaluations` field. This script polls.

**2. Retrieve the session and print each evaluation.** With the Python SDK:

```python
session = client.beta.sessions.retrieve(session.id)
for ev in session.outcome_evaluations:
    print(f"{ev.outcome_id}: {ev.result}")
```

A passing run prints a line like `outc_01a...: satisfied`. A result of `needs_revision` means that the agent starts another iteration, so poll again later.

**3. Know where the work was saved.** The agent writes its deliverables to `/mnt/session/outputs/`. Self-hosted sandboxes have no such directory, so this step and the next do not describe them.

**4. Wait for idle, then fetch.** Once the session is idle, get the deliverables through the Files API with `scope_id=session.id`. Outcomes have no download route of their own; this is the ordinary session-outputs mechanism.

**5. Check the beta header on the file listing.** `files.list` needs the `managed-agents-2026-04-01` header in order to use `scope_id`. The SDK sets that header automatically on `client.beta.sessions.*` calls, such as the `retrieve` in step 2, so confirm separately that the listing request carries it.